**Four habits to replace when the agent runs on Amazon Bedrock**

Developers who learned Claude Managed Agents from the Claude API guides carry assumptions that don't hold in the Amazon Bedrock beta. The table pairs four of them with what applies there.

| Habit | What holds on Amazon Bedrock |
| --- | --- |
| Switching off web search or web fetch with an entry in the agent toolset's `configs` | Neither tool exists here. Any entry naming one returns a 400 error, including an entry that only turns it off. |
| Managing skills through the Skills API or attaching a prebuilt one | Both are absent. A skill is a folder in the sandbox, or in Amazon S3 if the sandbox is AgentCore Runtime. |
| Expecting a memory store to appear as a directory | Nothing is mounted. Add `memory_toolset_20261030` to the agent's tools. |
| Picking among multiagent types | `coordinator` is the only one. `multiagent_20261001` and advisors are unavailable, and so are dynamic workflows. |

Two rows call for extra care.

The web tool row catches cautious configurations. A team that disables web access in every agent as a matter of routine has to remove those entries from `configs` (`Configs` in the C# and Go SDKs) before the request will be accepted. An agent that does need search can get AWS's Web Search Tool as an MCP tool through Amazon Bedrock AgentCore Gateway.

The memory row carries a permission consequence. The memory toolset's default policy lets calls run with no approval, and deletes are among those calls. If a person must approve them, set `{"type": "always_ask"}` in the toolset's `default_config.permission_policy` and in each `configs` entry that names another policy.